**I have the code from the Claude Platform OAuth callback. What do I send to turn it into tokens?**

Make a `POST` request to the token endpoint, `https://auth.claude.com/v1/oauth/token`. In Claude Platform OAuth, which is in beta, the body can be JSON or form-encoded with a matching `Content-Type`. With placeholder values, a JSON body looks like this:

```json
{
  "grant_type": "authorization_code",
  "code": "<code from the callback>",
  "redirect_uri": "<redirect URI from the authorization request>",
  "code_verifier": "<PKCE code verifier>",
  "client_id": "<your client ID>",
  "client_assertion_type": "urn:ietf:params:oauth:client-assertion-type:jwt-bearer",
  "client_assertion": "<JWT from your identity provider>"
}
```

The `redirect_uri` must be the one you used when requesting authorization. The `code_verifier` is the PKCE string from which you derived that request's `code_challenge`. The last three fields authenticate your app, and the client assertion is a JWT that your identity provider issues and signs.